A network administrator is setting up routing rules on a gateway and must know the exact address to which Anthropic's API sends tracing data. In the Anthropic Terraform provider, the `anthropic_telemetry_destination` data source, which describes an OpenTelemetry destination, shows two fields named `endpoint_url`, and he has to read them in order.

First comes `traces.endpoint_url`. It is the full URL that the API posts traces to, exactly as registered, or `null` if the destination doesn't have one. When it holds a URL, that URL is his answer.

When `traces.endpoint_url` is `null`, he turns to the top-level `endpoint_url`, the base URL of the destination's OTLP/HTTP endpoint. The API then posts traces to that base URL with `/v1/traces` appended, so the path he routes is the base URL followed by `/v1/traces`.